**I'm terrible at remembering which call we settled things on. If I ask Claude something vague like what we agreed about pricing, can Wispr Flow help it dig that up?**

That is one of the cases the Wispr Flow integration for Claude is described as handling. Its marketplace listing calls the capability searching and recalling meetings and gives this sample question: "What did we decide about pricing last week?" Claude then locates the meeting in your Wispr Flow account, reads the transcript and answers from it. The sample question supplies a topic and a rough time, with no meeting title, and finding the meeting is Claude's part of the job.